**Reading a Claude Opus 5.5 charge in the legacy cost report**

Consider a token charge for Claude Opus 5.5 at the standard service tier and standard speed, in the 0-200k input context window, with the global inference geo. The legacy Claude API cost report records it as `"cost_type": "tokens"`, `"model": "claude-opus-5-5"`, `"service_tier": "standard"`, `"speed": "standard"`, `"context_window": "0-200k"` and `"inference_geo": "global"`, plus `"description": "Claude Opus 5.5 Usage - Input Tokens"` and `"token_type": "cache_creation.ephemeral_1h_input_tokens"`. Without grouping by description these fields are `null`, except `inference_geo`, which is `null` without grouping by inference geo. This is the sample cost item of Get Cost Report, `GET /v1/organizations/cost_report`; new work belongs on `GET /v1/organizations/analytics/cost`.